# Worked Example: Following One Read Through Access Transparency

Consider a company that builds on Claude Platform on AWS and qualifies as an eligible customer for Access Transparency, Anthropic's feature for recording when its personnel read a customer's retained content. Eligible customers on the Claude API can obtain the same feature.

**Setting up.** The company contacts its Anthropic account representative, who can set up the request for Access Transparency. Assume the feature is now active for the company.

**A person reads content.** On a Monday, a member of Anthropic's staff reads some of the company's retained Claude Code content. Because a person did the reading, Access Transparency adds an `anthropic_access` event to the company's Compliance API Activity Feed. Anthropic states that events arrive within 2 business days, so with no holidays that week the company should see the entry by Wednesday. The event shows when the read occurred, which department made it, and the reason for it.

**A second read.** On Thursday, Anthropic personnel read retained Messages API content from the same company. Since an event is added each time such content is read, a second `anthropic_access` event follows, again within 2 business days.

**Automated processing.** During the same week, the company's content goes through automated processing with no person reading it. No `anthropic_access` event results from that processing, because Access Transparency covers access by people only. At the end of the period, the feed holds two such events, one for each human read.